Community listings and local servers are two cases in which Claude blocks the origins of embedded sites, the websites that an MCP App loads in an `<iframe>` in its view. A directory connector whose Connectors Directory listing is Community has its origins blocked, and so does a local server. One distinction applies: a server on the developer's own machine that Claude reaches through a tunnel URL is a custom connector, which follows the custom connector rules.